Changing a default, or making a function reject an input it used to accept, goes unnoticed by the breaking-change check of the Anthropic Rust SDK, so the contributor has to flag it. The check works by compiling a use of each public item in the base, generated or hand-written, and a function's behavior falls outside that. CLAUDE.md in anthropics/anthropic-sdk-rust describes this limit of the check, which is named `detect-breaking-changes`.